An operations analyst at a publishing house is building a spreadsheet that catalogs the company's agent environments. Before choosing columns, he asks what Terraform can report about each one.

The `anthropic_beta_environment` data source, part of the Anthropic Terraform provider (public beta), returns nine top-level read-only attributes: `archived_at`, `config`, `created_at`, `description`, `id`, `metadata`, `name`, `scope` and `updated_at`. Seven of them are Strings. The exceptions are `metadata`, a Map of String, and `config`, a set of nested attributes describing either an Anthropic Cloud or a self-hosted configuration. He supplies an `environment_id` and picks the attributes he wants as columns.

```hcl
variable "environment_id" {
  type = string
}

data "anthropic_beta_environment" "row" {
  environment_id = var.environment_id
}

output "catalog_row" {
  value = {
    id    = data.anthropic_beta_environment.row.id
    name  = data.anthropic_beta_environment.row.name
    scope = data.anthropic_beta_environment.row.scope
  }
}
```